**Q: Someone told me Anthropic's clinical-trial-protocol skill requires REDCap and a fixed five-day data entry deadline. True?**

No on both counts. For electronic data capture, the Section 10.9 template of the clinical-trial-protocol skill in anthropics/healthcare has Claude name whichever electronic case report form (eCRF) system applies. "Medidata Rave" and "REDCap" are examples, and "TBD" is allowed. Sites reach the eCRF through a secure web browser, with role-based access control and unique usernames and passwords.

The deadlines are placeholders written as "[X] days". The example values are 3-5 business days after a visit for entering data and 5 business days for responding to data queries.